**Can a session change modes and keep its prompt cache?**

Yes, provided nothing at the front of the request is rewritten. A developer who wants a Claude API agent to fan work out to subagents for some turns and work per request on others can leave the system prompt alone and add the instruction later in the conversation. Anthropic's Python orchestration mode example does this with mid-conversation system messages: `{"role": "system", "content": ...}` items in `messages`, while every call passes the same `SYSTEM_PROMPT`. Check model and platform support for the feature first.

```python
system=SYSTEM_PROMPT,  # static for the whole session
messages=self.messages,  # includes entries like {"role": "system", "content": MODE_ENTER}
```